**Q: Two linked workspaces need EFS. One is idle, and the other handles a customer's live Claude API calls all day. Is the prep work the same for both?**

The busy one has an extra item. Before turning on Enterprise Frontier Safeguards (EFS) in any already linked workspace, which is a workspace tied to one customer's user profile, you review what turning on EFS changes. That covers the idle workspace.

For the workspace that carries traffic, you also review when and where Access Transparency turns on. Both checks belong to the first step, ahead of the Admin API request that attaches the customer's bucket and ahead of attaching any key.

All of this assumes that neither workspace is on Legacy zero data retention, where EFS can't be enabled.